Individual account holders on the Pro, Max, or Ultra plan are the ones who can have one Claude project send messages to their other projects. Access is through the Claude apps, and the release is a beta, so Anthropic cautions that how it works may change while the beta lasts. The feature, messaging between projects, appeared in the Claude changelog on December 22, 2026.